Server-side fallback and client-side fallback on Claude Platform both apply fallback credit for the developer. Fallback credit bills the already cached part of a conversation at the cache read price when a refused request is retried on another model. The exception is a retry that the developer writes by hand: there the credit is redeemed only by sending the token from the refusal with the retry.